**Case study: a game studio's oversized dialogue job on Claude Sonnet 5.5**

A small studio wanted Claude Sonnet 5.5 to write all the dialogue for one story arc in a single response, estimated at 200K output tokens. The synchronous Messages API caps output for this model at 128K tokens, so the first plan did not fit.

The writers began by converting their lore files from words into tokens. On the current tokenizer, introduced with Claude Opus 4.7, 1M tokens holds about 555k words or 2.5M Unicode characters. One writer remembered a figure of 750k words, which applies only to models before that tokenizer. The separate rule of thumb that 200k tokens is roughly 150k words has the same ratio as that older figure. The lore came to 111k words, or about 200K tokens at the current rate, well inside the 1M-token context window.

The Message Batches API solved the output problem. For Claude Sonnet 5.5 it allows up to 300K output tokens as a beta feature, on the condition that this beta header is sent:

```
output-300k-2026-03-24
```

Batching also halved the bill, since input and output both receive a 50% discount on the base prices of $2 and $10 per million tokens. The 200K input tokens cost $0.20 and the 200K output tokens cost $1.00.

Before committing, the studio checked which other models could run the same job. The header is supported by Claude Opus 5.5, Claude Opus 5, Claude Opus 4.8, Claude Opus 4.7, Claude Opus 4.6, Claude Sonnet 5.5, Claude Sonnet 5, Claude Sonnet 4.6, and Claude Haiku 5.5.